**Q: What stops an attacker from starting a sign-in themselves and getting me to paste their value into the Claude add-in for Office?**

A: The OAuth `state` check does. Before Google sign-in for Vertex AI or MCP connector authorization begins, the add-in generates a random `state` value and stores it locally. The identity provider's redirect to the callback page on `pivot.claude.ai` includes `state` alongside the one-time authorization `code`.

When you paste the value back into the add-in, it verifies that the pasted `state` matches the one it generated and stored before sign-in, and it rejects a mismatch. This check in Claude's Office add-ins prevents an attacker from tricking a user into completing a sign-in that the attacker initiated.